To watch verdicts without blocking anyone, a developer at a ski resort operator planned to hard-code the prompt-screening server to approve everything, then redeploy later. The settings page already offers a watch-only state.

In Inference hooks for Claude Enterprise, an Owner or Primary owner finds **Mode** under **Failure handling**. Its options are **Allow the request**, **Block the request** and **Shadow mode**, in which the AI security server returns real verdicts but a deny blocks nothing. Selecting **Shadow mode** isn't sufficient alone: prompts flow to the server only after **Enforce verdicts** is turned on.

Leaving is a change to the same setting. Switch **Mode** to **Allow the request** or **Block the request**, and verdicts are enforced again once enforcement is on. With **Check files** (beta) on, a few files can still be refused during shadow mode.